# Troubleshooting: MCP Events push delivery does not work through Kody

**Symptom.** A team routes its Model Context Protocol (MCP) connections through Kody and plans to receive events by push. Kody has an entry in the Events column of the MCP Extension Support Matrix, so the team assumed that every delivery mode was available.

**Background.** Events (`io.modelcontextprotocol/events`) is the official MCP extension for subscribing to upstream events. It offers three ways to receive them: poll, push and webhook.

**Cause.** An entry in the Events column is not always full support. Only a check stands for all three modes. When the cell lists modes by name, the list is exhaustive. Kody's cell names poll and webhook, so push is outside what the community-maintained matrix records for Kody.

**Fix.** Plan for poll or webhook delivery when Kody is in the path.

**If poll or webhook also behaves unexpectedly,** two further checks apply.

1. *Draft versus final specification.* Most of the Events implementations in the matrix were written before SEP-3415 reached Final status, and they track the draft specification. The matrix makes this statement about most of the implementations without naming them, so a row alone does not tell you which version a given product follows.
2. *Both sides must opt in.* A client uses an extension only if client and server have each declared it. A client finds the server's side of that declaration by reading `extensions` in the server's `server/discover` response. If Events is missing there, the extension is not used with that server, whichever modes the client supports.